An `invalid_request_error` (HTTP 400) whose message includes `` `tool_use` ids were found without `tool_result` blocks immediately after `` points to one of two faults in a Claude Messages API follow-up to a mixed `tool_use` response. A mixed response holds client tool calls, which your code runs, plus a server tool call that is still waiting. The first fault is a client `tool_use` block that received no `tool_result`. The second is text or other content positioned before the `tool_result` blocks in the user message.